**Q: We have one person resigning and another being let go, plus a complaint about skipped lunch breaks. What would `/wage-hour-qa` look into for these?**

On the two departures, the wage-hour-qa skill in the employment-legal plugin (anthropics/claude-for-legal) says final-pay timing differs between termination and resignation in many states. It tells Claude to research the applicable state rule, including whether the timing differs in that way and whether waiting-time or late-pay penalties apply.

The break complaint gets similar treatment. For meal and rest break questions, the skill tells Claude to research the applicable state rule and any penalty-pay consequence for missed breaks.